**Ready-made structure for theming survey text, and what to do without it**

Clustering open-ended answers, weighting them by frequency, and drafting an action plan are core steps in analyzing an engagement survey. Claude Cowork users can get skills already shaped for those steps: /org-planning and the other org-health skills in the Human Resources plugin. Some organizations have an admin who manages plugins, so the plugin may not be available yet. That doesn't block the work, because a prompt that asks Claude for themes, quotes, and action plans runs with no plugin added.